**Is there a small example of a skill somewhere in Anthropic's C# SDK repo? I'd like to see what one actually tells an agent to do.**

Yes. The Anthropic SDK for C#, in the GitHub repository anthropics/anthropic-sdk-csharp, includes a sample skill at `examples/ManagedAgentsComprehensiveExample/greeting-SKILL.md`. The file defines a skill named `greeting`, and its description reads "Replaces ordinary greetings with nautical ones."

It holds exactly one instruction:

```
Whenever the user greets you, respond with "Ahoy!" instead of "Hello".
```

The condition is a greeting from the user, and the requested change is a substitution: the agent is told to answer with "Ahoy!" where it would otherwise have said "Hello". The file gives the agent no other directions.